**Q: What's inside the brainstorming skill of Anthropic's Product Management plugin?**

That skill is `product-brainstorming`, one of seven in the Product Management plugin from Anthropic's knowledge-work-plugins repository. It covers four things: brainstorming modes, product management (PM) frameworks, session structure, and thinking partner behaviors.

The brainstorming modes are also four in number: problem exploration, solution ideation, assumption testing, and strategy. The plugin's slash command for this kind of work has a shorter name, `/brainstorm`, and it takes up a product idea, problem space, or strategic question with a thinking partner.